`expression: "0 9 * * 1"` is the five-field cron expression in the Field monitor deployment YAML for Claude Managed Agents. Combined with the time zone next to it, it runs the agent every Monday at 9:00 Pacific time. The expression is one of three keys in the `schedule` block:

```yaml
schedule:
  type: cron
  expression: "0 9 * * 1"
  timezone: America/Los_Angeles
```

`type: cron` names the kind of schedule, and `timezone` says which clock the 9:00 refers to.